Log in to the host that runs your Claude Enterprise MCP tunnel under Docker Compose (the first host, when hosts were added), change to the deployment directory, and one pipeline gives you the certificate authority (CA) fingerprint:

```bash
sudo cat data/ca.crt | openssl x509 -noout -fingerprint -sha256 | cut -d= -f2 | tr -d : | tr A-F a-f
```

The file it reads, `data/ca.crt`, is where such an install keeps its CA certificate. These steps are for release 3.0.0 or later and are not the ones to follow if the install uses your own server certificate.